# How to Choose Scopes for a Zoom Events On-Demand Video Channel App

Zoom Events has VOD channels, which its scope descriptions call on-demand video channels. These steps map the work of an app to Zoom's classic OAuth scopes, the named permissions that are each associated with certain APIs. They follow the classic scopes reference in the partner-built Zoom plugin of anthropics/knowledge-work-plugins. Every scope below also has an `:admin` variant with an identical API list.

1. **Browse the channels.** To call List channels, Get VOD channel details or List VOD channel videos, request `zoom_events_vod_channels:read` or `zoom_events_vod_channels:read:admin`. Both are described as "View on-demand video channels".

2. **Build and maintain the channels.** Request `zoom_events_vod_channels:write` or `zoom_events_vod_channels:write:admin`, described as "View and manage on-demand video channels". Six APIs sit here. Three act on the channel record (Create VOD channel, Update VOD channel, Delete VOD Channel), two act on its videos (Add VOD channel videos, Delete VOD channel video), and the last is VOD channel actions.

3. **Handle registration.** Registration has its own family. `zoom_events_vod_registration:write` and `zoom_events_vod_registration:write:admin` are associated with VOD channel registration and with update VOD channel registration questions. For List VOD Registration and Get VOD Registration Questions, use `zoom_events_vod_registration:read` or `zoom_events_vod_registration:read:admin`.

4. **Pull the report.** Get VOD channel registration report is the only API listed under `zoom_events_vod_reports:read`, and also the only one under `zoom_events_vod_reports:read:admin`.

An app that does all four jobs with the non-admin variants would ask for these scopes:

```
zoom_events_vod_channels:read
zoom_events_vod_channels:write
zoom_events_vod_registration:read
zoom_events_vod_registration:write
zoom_events_vod_reports:read
```